Reporting, strategizing and launching faster by chatting directly with Klaviyo is the stated purpose of one plugin in the Claude marketplace. The listing that makes this claim sums it up in a tagline, "Report, strategize & create with real-time Klaviyo data", which names three activities and says that the data behind them is real-time. The plugin carries the plain name Klaviyo.